At a research institute, scientists keep their work on scattered drives and in oddly named directories. Olu, the IT lead, can't tell where it all lives, yet he must move Claude Desktop from the institute's cloud provider to Claude Enterprise.

His safest route is to leave `allowedWorkspaceFolders`, the key that limits which folders Claude uses, out of the policy or profile for now. The same advice holds when work sits in folders he doesn't intend to list. While the key is absent, it limits no folders in Claude Enterprise, and it also doesn't turn on the command sandbox in Code sessions.

Olu adds the key to a computer only after that computer's users have finished migrating. From that point, sessions running on it open without folders outside the list. He therefore first has users move that work into a listed folder and attach it.